**Python: take a channel out of Claude Tag and print its ID**

Once Claude is turned off in a Slack channel, which matters because the API usually rejects a removal otherwise, a short Python SDK script deletes the channel's Claude Tag data for good and prints the removed ID:

```python
client = anthropic.Anthropic()

deleted = client.beta.organization.claude_tag.slack_channels.delete("slch_011CZkZmRt4vNq8sHbYw2KdX")
print(deleted.slack_channel_id)
```

The method is `slack_channels.delete`, found under `client.beta.organization.claude_tag`. It is part of the beta Claude Tag API, available to Claude Enterprise organizations alone.